**Adding full names to a group roster**

A roster that shows group members by full name draws on two Claude Compliance API lists. The name comes from the organization users list, where each user record has a `full_name`. The membership comes from `GET /v1/compliance/groups/{group_id}/members`, whose records carry `user_id` and `email` along with `created_at` and `updated_at` timestamps. That second endpoint is List Compliance Group Members.